Inside one self-hosted Claude Managed Agents deployment, leave the server API key with administrators, and separate callers with single sign-on: turn it on, then assign each group the `developer` role or the `user` role. One gap remains after this setup. If a sandbox holds a credential, code that an agent runs there can use it to call the server, since roles restrict nothing beyond the requests made with a caller's own token.